`thinking: {type: "adaptive"}` is the Claude API thinking configuration to use on Fable and Mythos 5/5.1/5.2, Opus 4.6+ and Sonnet 4.6+. Older Claude models take a different form, `thinking: {type: "enabled", budget_tokens: N}`. The TypeScript SDK request below uses the adaptive form with Claude Opus 5.6.

```typescript
const stream = client.messages.stream({
  model: "claude-opus-5-6",
  max_tokens: 64000,
  thinking: { type: "adaptive" },
  messages: [{ role: "user", content: "Analyze this problem" }],
});
```